A graduate student in public health keeps a deck of flashcards with objections to her stance on sugar taxes. After a week she has memorized them all, and none of them address the particular version of the policy that she defends.

An artifact that uses Claude solves this. An artifact is an interactive tool that Claude builds, and a debate simulator of this kind uses Claude inside the tool in real time. Its counterarguments are not pre-written responses. Claude generates them on demand, and they adapt to her specific position. She asks Claude for a debate simulator artifact, states her topic and position, and starts defending it. The first time the artifact uses Claude, she sees a request and chooses whether to allow it; allowing it lets the simulator use Claude's reasoning.